Funding a Claude Tag rollout in Slack happens in a set order. The organization buys usage credits during setup; organizations that don't see that step set the monthly limit at launch instead. It then launches Claude Tag. After launch, it opens the Usage page and sets a limit on the pilot channel, and adds the organization spend limit there too if that wasn't already set at launch.